For a handover note on a museum's catalog-tagging agent, the outgoing developer wants to list what accompanies each request from their own agent server to the model. His draft says only "the prompt."

The agent runs on self-hosted Claude Managed Agents with the default inference provider, the Claude API. An agent is the definition that the team creates, a session is a run that they start with it, and an environment has a work queue that workers poll. Each model call from the server to the Claude API carries:

- the conversation so far, including tool inputs and tool results
- the ID of the call's session
- the ID of that session's agent
- the ID of that session's environment

The conversation goes to whichever inference provider is configured. The three IDs are stated for calls to the Claude API.